Steady state in a Claude rollout is defined by three signs, reached during Phase 3 (Scale and Monitor). Every major department has an owned plugin and an active champion, the adopter who drives usage on the team. New skills enter the library faster from champions than from the program team. Quarterly ROI reporting is running, and it is based on business value and not only on time saved.